Which Claude Platform APIs let Claude discover tools from a large catalog as it needs them? A Messages API call can do so whichever model it targets, and so can a request submitted through the Message Batches API. Managed Agents is the place where this capability is missing. A design that depends on searching deferred tool definitions therefore fits Messages API or batch requests, both of which accept the tool search tool.